Five get tools divide, by their names, into three subjects. Fields are the subject of `get_custom_fields` and `get_system_field_names`. Integrations are the subject of `get_org_integrations` and `get_portfolio_item_integrations`. Deliverables are the subject of the last one, `get_portfolio_item_pdlc_deliverables`. This group of five appears in the tool list of Dragonboat, a plugin available in the Claude marketplace.